**Knowing when to draw the empty bubble**

A front-end developer for a recipe assistant wants a blank message bubble to appear as soon as the agent begins answering, then fill in. Her app uses Claude Managed Agents (beta), and its stream connection opts in to previews through `event_deltas[]`.

The cue is `event_start`. It opens a preview of a buffered event, meaning the complete event that arrives later. Its `event` field holds only the previewed event's type and id, with no text:

```json
{
  "type": "event_start",
  "event": { "type": "agent.message", "id": "sevt_011CZkZGPp1iBcp4kaQSihUm" }
}
```

She creates the bubble keyed by that id. Zero or more `event_delta` events with the same event id follow, and the buffered event carrying the id normally concludes the preview. If the model request ends early through an error or interrupt, its terminal `span.model_request_end` closes the preview instead.